**Sending `!` commands to PowerShell**

Two kinds of `!` commands in Claude Code can be made to run in PowerShell, provided the preview PowerShell tool is enabled first. For the `` !`command` `` blocks inside a skill, add a line to that skill's frontmatter reading `shell: powershell`. For the `!` commands used interactively, the setting belongs in `settings.json` and reads `"defaultShell": "powershell"`.